**Architecture memo: memory stores with self-hosted sandboxes**

*Question.* Our agents on Claude Managed Agents execute tools in self-hosted sandboxes. We want to know what changes if we attach memory stores, the beta feature that holds text documents for an agent across sessions.

*How the files arrive.* In a self-hosted sandbox, the store's directory is a copy and not a live mount. Our environment worker downloads each attached store into the sandbox before the agent's tools run, then keeps that copy in sync with the store.

*Platform constraint.* Memory stores are in beta on the Claude API, Amazon Bedrock, Claude Platform on AWS and Claude Models on Google Cloud (Anthropic managed). Two of these rule out our combination. On Claude Platform on AWS, sessions on self-hosted environments cannot attach stores, and Claude Models on Google Cloud (Anthropic managed) has the same restriction.

*Data retention.* The feature is not eligible for ZDR, with one exception: self-hosted Managed Agents under Legacy ZDR. Sessions are stateful resources, and a transcript persists until we delete it.

*Models we can choose from.*

- Fable: `claude-fable-5-2`, `claude-fable-5-1`, `claude-fable-5`
- Mythos: `claude-mythos-5-2`, `claude-mythos-5-1`, `claude-mythos-5`, `claude-mythos-preview`
- Opus: `claude-opus-5-6`, `claude-opus-5-5`, `claude-opus-5`, `claude-opus-4-8`, `claude-opus-4-7`, `claude-opus-4-6`, `claude-opus-4-5-20251101`
- Sonnet: `claude-sonnet-5-6`, `claude-sonnet-5-5`, `claude-sonnet-5`, `claude-sonnet-4-6`
- Haiku: `claude-haiku-5-5`, `claude-haiku-4-5-20251001`

*Recommendation.* We run the self-hosted pilot on the Claude API with `claude-sonnet-5-5`, which is on the supported list, and we treat the worker's download-and-sync step as part of the system that we operate.